**`Prompt stream failed; closing stdin` in the Python Agent SDK**

`Prompt stream failed; closing stdin: <your exception's message>` is the line the Python Claude Agent SDK logs at `ERROR` level when the async generator passed to `query()` raises an exception. Python prints it to stderr if logging isn't configured. The `async for` loop over `query()` ends with no exception. For the traceback, wrap the generator's body in `try`/`except`, log the exception with its traceback, and raise it again:

```python
async def prompts():
    try:
        yield next_message()  # your own code
    except Exception:
        logging.exception("prompt generator failed")
        raise
```